**Q: Our support bot's traffic is mostly easy questions. Isn't a random sample of them the fairest way to pick between Claude models on cost?**

A random sample is dominated by typical tasks, and on typical tasks every Claude model looks similar, so the cheapest one appears to win. The bill is decided elsewhere, by the tasks the cheap model fails. A failed attempt still bills its tokens, then the retry bills again, and then you pay whatever the failure costs downstream. Pull out the hardest tenth of your workload and compare the candidate models on that slice, reading cost per completed task and quality together.